"Too chirpy," says the owner of a watch repair workshop about the first draft of her chat assistant. The second draft is "too long." Her developer has a bullet outline of the conversation, with steps such as "customer asks about servicing, assistant explains," but nothing that shows how the replies should sound.

For support chatbots built with Claude, Anthropic's customer support agent guide offers a tip that fits. When outlining the ideal interaction for your own use case, it can be useful to write the actual words that the customer and Claude would say. Real dialogue gives a sense of three things: the ideal tone, the response length, and the level of detail wanted from Claude.

The developer and owner therefore script one full exchange about a stopped automatic watch, sentence by sentence, and agree on the wording before any prompt is written.